A school librarian named Tunde is following a colleague's directions for adding a bundle of skills and connectors to Claude, but his Claude desktop app looks different from hers and he can't find the starting point.

That bundle is a plugin, and every way of adding one to a Claude account starts from the plugins page, claude.ai/customize/plugins. How Tunde reaches it in claude.ai or the desktop app depends on what he sees:

* If the sidebar shows **Plugins**, he selects it.
* If the sidebar shows **Customize**, he selects it, then **Plugins**.
* From **Settings > Plugins**, he scrolls to the bottom and selects **Find and add more plugins**. With no plugins yet, he selects the **Plugins** link there instead.

Later, to check what he has already added, he opens claude.ai/customize/plugins/yours, which lists his plugins.